Rosa runs a flower shop. While closing March she notices two charges from the same wholesaler and wonders whether she paid one bill twice. The month-end-prep skill in Anthropic's Small Business plugin (GitHub repository anthropics/knowledge-work-plugins) covers this in Step 4, "Detect suspicious duplicates." It tells Claude to scan the register and flag a transaction only when all three conditions match:

- The amount is the same, within 0.01 in the business's currency.
- The vendor or customer name is the same.
- The transactions were posted within 5 calendar days of each other.

If Rosa's two charges meet only two of these tests, they are not flagged. Flagged pairs are presented to her, and she decides on each one. A pair may be legitimate, such as a recurring weekly subscription, or it may be a real duplicate to void.